Interleaved thinking arrives together with adaptive thinking in both the Messages API and Managed Agents, but the two Claude Platform products treat it differently. The feature is Claude's thinking between tool calls. For the Messages API, its state is on by default. For Managed Agents, its state is always on, and adaptive thinking is set by Managed Agents itself. Claude Opus 4.5 and Claude Haiku 4.5 are exceptions that interleave only with the deprecated extended thinking and the beta.